# New-hire runbook: workstation setup for Claude Managed Agents

Our team builds on Claude Managed Agents (beta) through the Claude API. Complete these items on your first day. Anyone working on Claude Platform on AWS or Claude Models on Google Cloud (Anthropic managed) should use that platform's setup steps in place of this list and adapt the Claude API examples.

**1. Get a Claude Console account.** Register at https://platform.claude.com/, or sign in to an existing account.

**2. Install `ant`, Anthropic's command-line tool.** Pick the option for your machine.

On macOS, Linux or WSL, use the install script:

```bash
curl -fsSL https://platform.claude.com/install/ant.sh | sh
```

On macOS, Homebrew also works:

```bash
brew install anthropics/tap/ant
```

With Go 1.26.11 or later, you can install from source. The binary lands in `$(go env GOPATH)/bin`, so run the second line if that directory is missing from your `PATH`:

```bash
go install github.com/anthropics/anthropic-cli/v2/cmd/ant@latest
export PATH="$PATH:$(go env GOPATH)/bin"
```

On Windows, open Windows Subsystem for Linux (WSL) and run the curl command there.

**3. Sign in.**

```bash
ant auth login
```

A browser window opens. On your first sign-in, choose an organization if you belong to several, and then choose a workspace.

**4. Know the two conditions.** From here, the Claude SDK and the CLI pick up your signed-in credentials without further configuration, unless the `ANTHROPIC_API_KEY` environment variable is set. Windows users who signed in from WSL must also run their code in WSL, because that is how the code finds the sign-in.